**Claude Tag request triage**

Claude Tag can triage a Slack intake channel, meaning a channel such as #ask-it, #design-requests or #legal-help where people post questions and someone has to route or answer each one. Setup takes two Slack messages, pasted in the request channel in order. After that, when a person tags `@Claude` on a request, Claude replies inside the thread. It answers what it can, flags duplicates and routes the rest. A weekly rollup also appears as a top-level post in that same channel and sweeps up requests that were never tagged.